**Three stages that need message processing**

Authenticating, joining a meeting and running the main loop each require a Zoom Windows SDK app to process Windows messages. The authentication wait begins after `authService->SDKAuth(authContext)`. The join wait begins after `meetingService->Join(joinParam)` and lasts until the meeting status becomes in-meeting, written `IN_MEETING` in the example. The main application loop has no pause in the requirement and handles messages continuously until exit. The Zoom plugin's Windows message loop guide states each of these as a must.